**`environment_id`, `guest_policy`, `reply_mode`: spelling per SDK**

`environment_id` (where sessions run), `guest_policy` (behavior around Slack guests) and `reply_mode` (how Claude participates) are the multi-word settings of the Claude Tag API, a beta for Claude Enterprise organizations. Four SDKs respell them:

| Setting | Java | PHP | C#, Go |
| --- | --- | --- | --- |
| `environment_id` | `environmentId` | `environmentID` | `EnvironmentID` |
| `guest_policy` | `guestPolicy` | `guestPolicy` | `GuestPolicy` |
| `reply_mode` | `replyMode` | `replyMode` | `ReplyMode` |